**Live text now, complete message afterwards: one call in the Claude Python SDK?**

*Our CLI tool has to show Claude's words as they arrive, and it also has to save the complete response at the end. Do I stitch the pieces together myself?*

You don't need to. The recommended streaming helper in the Anthropic Python SDK, `client.messages.stream(...)`, accumulates state while the response arrives. Its `text_stream` yields the incremental text for display, and `get_final_message()` returns the accumulated message:

```python
with client.messages.stream(
    model="claude-opus-5-6",
    max_tokens=64000,
    messages=[{"role": "user", "content": "Summarize the plot of Hamlet"}]
) as stream:
    for text in stream.text_stream:
        print(text, end="", flush=True)
    message = stream.get_final_message()
```

Save `message` once the loop ends. Both needs are covered by a single Claude API request.